As a client-side tool, Claude's computer use tool (desktop control through screenshots, mouse and keyboard) leaves the capture and storage of screenshots and files to the developer's environment. Anthropic does not capture or store them; it processes the screenshot images and action requests in real time as part of the API call. The tool is eligible for zero data retention (ZDR), since the application controls where and how this data is kept. Restrictions on that eligibility apply to Covered Models.